Installs that use a setup token each add one certificate authority (CA) to a Claude Enterprise MCP tunnel. An install is a copy of the tunnel stack on its own cluster or host, and one tunnel can be served from several of them. The tunnel holds at most two CAs, so a first and a second install with setup tokens bring it to the maximum. An added Docker Compose host works differently: setup isn't run there, and it uses the server certificate and CA of the first host.